**Glossary: terms for image coordinates on Claude Platform**

**Origin.** The point `(0, 0)`, which for Claude's coordinates is the upper-left corner of the image. Values of x grow toward the right edge and values of y grow toward the bottom, as in the usual image convention.

**Visual token cost.** The number Claude compares with the model's token budget when deciding whether to shrink an image: `⌈width / 28⌉ × ⌈height / 28⌉`, where each quotient is rounded up. A 300×150 image costs 11 × 6 = 66 tokens.

**Resolution tier.** The class of a model, which sets two image limits:

| Tier | Edge limit (either side) | Visual token limit |
|---|---|---|
| Standard | 1,568 px | 1,568 tokens |
| High-resolution | 2,576 px | 4,784 tokens |

**Resized dimensions.** The largest size that preserves the aspect ratio and passes both limits of the tier. An image that already passes keeps its size.

**Processed image.** The picture after that resize. Coordinates in Claude's answers are pixel positions within it, which may differ from positions in the uploaded file.

**Padded dimensions.** The size after Claude adds contentless space along the bottom and right edges until each side reaches the next multiple of 28. Every image gets this treatment, whether or not it was resized: 924×1307 turns into 924×1316, and the 300×150 image turns into 308×168. Normalizing or rescaling must use the resized dimensions, since the padded ones distort each coordinate slightly.

**Pre-resize and rescale.** The two ways to make Claude's coordinates usable. Pre-resizing means shrinking the image yourself so that the returned numbers match your copy one-to-one. Rescaling means converting the returned numbers to fit the original.